# Review Comments: A Cost Estimator for Claude Models

A pull request adds this Python estimator for prompt caching costs on the Claude API, in dollars per million tokens (MTok):

```python
INPUT_PRICE = {
    "Claude Sonnet 5": 2,
    "Claude Sonnet 5.6": 2,
    "Claude Opus 5.6": 4,
    "Claude Fable 5.2": 8,
}
CACHE_READ_RATE = 0.10
SONNET_5_CACHE_WRITE = 2.50
```

**The input prices are right.** The matching output prices are $10 for both Sonnet models, $20 for Claude Opus 5.6 and $40 for Claude Fable 5.2. Claude Haiku 5.5, if added, is priced from $0.10 input and $0.50 output, so treat those as starting figures.

**A single `CACHE_READ_RATE` is wrong.** A cache read costs a share of the base input price, and the share depends on the model. Ten percent is the general rate and holds for Claude Sonnet 5, giving $0.20 / MTok. The other three rows have lower rates:

```python
CACHE_READ_RATE = {
    "Claude Sonnet 5": 0.10,
    "Claude Sonnet 5.6": 0.05,
    "Claude Opus 5.6": 0.05,
    "Claude Fable 5.2": 0.025,
}
```

The 5% rate also covers Claude Opus 5.5 and Claude Sonnet 5.5. The 2.5% rate also covers Claude Mythos 5.2, Claude Fable 5.1 and Claude Mythos 5.1.

**One write price is too few.** Claude Sonnet 5 bills a 5-minute cache write at $2.50 / MTok and a 1-hour cache write at $4 / MTok:

```python
SONNET_5_CACHE_WRITE = {"5m": 2.50, "1h": 4.00}
```

**Flag the legacy row.** Claude Sonnet 5 is Active (legacy), with retirement no earlier than June 30, 2027, and Claude Sonnet 5.6 is the current Sonnet model.